**Q: I assumed that bringing in Claude skills would mean our senior people spend even more time checking junior work. Is that what happens?**

Anthropic's guide "The AI investment firm" describes the opposite. Skills are sets of instructions, written by senior people, that Claude follows much like an employee would, and they encode the firm's best practices. Because of that, the guide says, junior employees don't have to start from zero. Senior employees, in turn, spend more of their time on judgment calls and coaching than on checking junior employees' work.